Instead of relying on the environment-wide service key, a self-hosted worker in Claude Managed Agents (beta) can act with a credential tied to a single session. It can arrive on the work item that the worker claims from the queue. Three handling rules apply: the value must never be logged, it stays away from shared volumes and images, and only the sandbox serving that session receives it. The field is named `secret`, spelled `Secret` in the C# and Go SDKs.